A publisher's data engineer sends Claude the back catalog for summarizing, then gets pulled onto another project. He figures he can collect the output whenever the editors ask for it, perhaps in two months.

That is too late. He submitted the work as a Message Batch, a group of requests sent to the Claude API together, and Message Batch results stay available for 29 days after the batch is created. The count starts at creation, not when Claude finishes, so a batch that takes its full 24 hours has already used a day of that period. The safer plan is to fetch the results once the batch's `processing_status` is `ended` and save them in his own storage. In the Python SDK:

```python
results = {}
for result in client.messages.batches.results(batch.id):
    results[result.custom_id] = result.result
```

Here `custom_id` is the ID he assigned to each request.